Anthropic's Claude Code team runs Claude Ship on many of its own pull requests, and in the November 23, 2026 announcement it named who can act on customer feedback as one of the biggest changes. Its example was a product manager who reads a piece of feedback, talks through ideas and tradeoffs with Claude Tag, and has Claude Tag open a pull request. The product manager moves on while Claude Ship handles review, fixes, and an approval decision.